A school librarian covering a first-grade class wants story time to build understanding, with every child talking about the book.

For K–2 standards in Reading Literature or Informational text (RL/RI), the `k12-lesson-plan-creation` skill in Claude for Teachers uses Lesson Type B, Comprehension via Read-Aloud. The typical arc opens with a 5-minute Phonics Warm-Up. In the Read-Aloud, the teacher reads the anchor text aloud and stops at planned points for oral text-dependent questions. Text-Dependent Discussion follows as oral think-pair-share, with questions progressing from general understanding to key details, vocabulary and simple inference, and every student responds.

Vocabulary then covers 2 Tier 2 words with definition, context and examples. In Shared Writing, the class co-constructs a written response using those target words. The Exit Ticket is one oral or simple written comprehension question.